**`name` and `display_color` in Update Workspace**

`name` and `display_color` are optional string parameters of Update Workspace (`POST /v1/organizations/workspaces/{workspace_id}`) in the Claude API's beta organization API. `name` holds the name of the Workspace and takes 1 to 255 characters. `display_color` is the hex color code that represents the Workspace in the Anthropic Console. It has a maximum length of 7 and must match the pattern `^#[0-9A-Fa-f]{6}$`.

```json
{
  "name": "Production",
  "display_color": "#1A73E8"
}
```